A site reliability engineer browsing Anthropic's GitHub repository anthropics/oncall-kit opens a file full of alerts and incident numbers and wonders whether she is reading a real outage history. She is not. The file, `test-fixtures/corpus/alerts-channel.md`, is a test fixture, meaning sample data for testing, and its heading says so: "#ci-alerts scrollback (FICTIONAL — test fixture)". It imitates a chat channel for continuous-integration alerts. Most lines record an alert firing and point to an incident thread, while some record a warning that cleared itself:

```
[2026-05-05] 🔔 `mq-depth` FIRING → thread: INC-2012
[2026-05-06] 🔔 `ci-disk-pressure-warning` FIRING → auto-resolved 9m later, no action, no incident
```

The entries run from 2026-05-05 to 2026-07-05. The alert names, INC numbers and dates are all invented, so she should not cite them as events that happened.